The playlist helper at a community radio station runs on Claude Fable 5.1 and stamps its build version and active feature flags into its instructions. After a flag flips, replayed `thinking` blocks fail the Claude API's prefix check, which requires the conversation before each block to be unchanged. The diff script `prefix_diff.py` prints `system[i] changed at char N`.

That line means `system_rerendered`: the system prompt was rebuilt with per-request content. Look for time or environment reads near the prompt builder, or a template rendered on each request:

```python
system = template.format(version=os.environ["BUILD"], flags=current_flags())
```

The fix in Python is to render once and keep the result with the conversation:

```python
if conversation.system is None:
    conversation.system = template.format(version=os.environ["BUILD"], flags=current_flags())
system = conversation.system
```

Persist those exact bytes and replay them on every later request. A flag that changes later is announced in an appended `role: "system"` message.